`/v1/organizations/rate_limits` is the organization endpoint of the Rate Limits API, part of the Claude Admin API. It returns the rate limits applied at the organization level for the Messages API and its supporting resources. The response leaves out limits that belong to other products, and Claude Managed Agents is one such product.